**Twenty minutes of resending the External Storage delete, and I just got a 503. Did I break something, and when do I escalate?**

A 503 on this call means that nothing changed, so try again later. Twenty minutes is also within the expected range. For a `draining` customer-owned S3 bucket on Enterprise Frontier Safeguards (EFS, in beta), once `status.removal_started` is `true` you resend the Admin API delete every few minutes until it succeeds, which can take about 30 minutes.

Escalate at the one-hour mark: if the delete is still refused after an hour, contact your Anthropic account team. The External Storage is only Anthropic's record of your bucket, but Anthropic's access to the bucket has to stay in place until the delete finishes, so don't remove the IAM roles while you wait.